**Decision guide: two choices when using the Context7 plugin**

Context7 is a plugin, maintained by Upstash, that brings library documentation into Claude Code. Two things are left for the user to decide: whether to supply an API key, and whether to name a library version.

**Choice 1: connect anonymously or with a key?**

- *Anonymously.* No setup is involved, since the API key is optional. The plugin connects without one and shares the anonymous rate limits.
- *With a key.* This is the route for using one's own Context7 plan. The key is created in the Context7 dashboard (context7.com/dashboard) and exported as an environment variable before Claude Code is launched, for example in `~/.zshrc` or `~/.bashrc`:

```bash
export CONTEXT7_API_KEY="your-api-key"
```

The plugin's MCP (Model Context Protocol) server configuration reads `CONTEXT7_API_KEY` automatically. Claude Code must be restarted once the variable is set, after which the dashboard is where usage can be verified.

**Choice 2: name a version or not?**

Context7 identifies a library by a library ID, such as `/vercel/next.js` for Next.js. When documentation for one particular version is wanted, the version goes into the ID itself.

| Goal | Example library ID |
|---|---|
| Identify Next.js | `/vercel/next.js` |
| Get documentation for Next.js v15.1.8 | `/vercel/next.js/v15.1.8` |

There is no need to guess which versions are on offer. The plugin's `resolve-library-id` tool returns the available versions, and the user can pick the one that matches the project.